A restart dialog that blocks Claude Desktop can mean that the grace period after a configuration change has ended. From that point the app restarts on its own once 2 minutes pass without activity and without a running task. The same dialog can also appear with no countdown at all, when an MDM (mobile device management) profile containing more than app-behavior keys reaches an already running app for the first time. The length of the grace period comes from the managed-configuration key `relaunchEnforcementHours`.